**Q: Our finance team is curious about the Rillet plugin for Claude, but nobody here has tried it yet. What kinds of accounting work is it actually supposed to handle?**

The plugin's Claude marketplace listing names four kinds of work. You can query financials, analyze revenue and SaaS (software-as-a-service) metrics, manage AR/AP, and create journal entries. AR/AP stands for accounts receivable and accounts payable, meaning the money owed to the business and the money it owes. According to the listing, you do these things in plain English once Claude is connected to your Rillet general ledger. The first two items involve reading and analyzing data, while creating journal entries means writing to the books.